Before turning on **Access all my projects** in Claude Duet's settings, a researcher wants one half-finished prototype left out, so Claude in her other projects doesn't borrow from abandoned ideas. Its access setting already shows as off, and she assumes that is enough.

It may not be. In Claude Code Projects (public beta), the switch also opens projects whose setting shows as off only because it was never changed or because access was turned off in Claude Duet. To keep the prototype closed, she opens it at claude.ai/code or in the desktop app, goes to **Project settings > General**, and turns off **Let Claude access this project from elsewhere**. Because it already shows as off, she turns it on and then off again.

Claude Duet then loses access to the prototype as well. Cross-project access is available on Pro, Max, and Ultra plans.